A product manager sketches a Zoom App for team retrospectives. Each small group should have its own discussion notes, while everyone should see the same agenda wherever they are. The breakout room guide in the Zoom plugin for Claude shows a pattern for this: room-specific state and global state are stored under different keys.

```javascript
const { meetingUUID } = await zoomSdk.getMeetingUUID();
const context = await zoomSdk.getMeetingContext();
const parentUUID = context.parentUUID || meetingUUID;

const roomState = await loadState(`room:${meetingUUID}`);
const globalState = await loadState(`meeting:${parentUUID}`);
```

Discussion notes go under `room:${meetingUUID}`, because `meetingUUID` is unique per room and so gives each group its own entry. The agenda goes under `meeting:${parentUUID}`, because `parentUUID` is the original meeting's UUID and links all breakout rooms to the main meeting. The fallback to `meetingUUID` covers the main room, where `parentUUID` is null.